# Design note: porting a reusable package to `anthropic` Python SDK 1.x

**Context.** Our package wraps the Claude API through the `anthropic` Python SDK and is imported by other people's programs. SDK 1.x moved its HTTP layer from `httpx` to `httpx2`, the API-compatible maintained fork, so the package's SDK-facing HTTP code has to follow.

**Rejected: the process-wide alias.** One call to `httpx2.alias_httpx()` would redirect `import httpx` and `import httpcore` across the entire process. That tool is reserved for applications. A library must never place it on its own import path on behalf of its users, so this package edits its imports.

**Type names.** Responses, requests, headers and URLs that the SDK returns are now `httpx2` types whose attributes match the old ones. Code that reads attributes stays as written. What changes is each `isinstance` check and annotation that names `httpx.Response`, `httpx.Request`, `httpx.Headers` or `httpx.URL`; these become `httpx2.Response` and its siblings.

**Names the SDK stopped re-exporting.** Four names that our signatures could borrow in 0.x are gone:

- `anthropic.Transport` gives way to `httpx2.BaseTransport`.
- `AsyncTransport` from `anthropic._types` gives way to `httpx2.AsyncBaseTransport`.
- `anthropic.ProxiesTypes`, and `ProxiesDict` from `anthropic._types`, give way to `httpx2.Proxy` or a proxy URL string.

**Tests.** The package fakes HTTP at the transport level, handing the SDK a client whose transport calls a handler function. Such fakes need the import swap and no alias call:

```python
import httpx2


def fake_client(handler):
    # handler is typed httpx2.Request -> httpx2.Response
    return httpx2.Client(transport=httpx2.MockTransport(handler))
```

**Dependencies.** Since the package now imports `httpx2` directly, it declares `httpx2>=2.0`. The `httpx2` version line starts at 2.0, so the specifier from the old `httpx` pin is not copied over.